The handler for partial output in a speechwriting assistant never fires. Its developer has the live connection open and events are arriving, yet none of them are the previews that the typing effect depends on.

On a Claude Managed Agents (beta) stream, the live-preview events `event_start` and `event_delta` are opt-in. StreamEvents, the SSE (server-sent events) endpoint for a session, sends them only when the client adds the optional `event_deltas[]` query parameter:

```http
GET /v1/sessions/{session_id}/events/stream?event_deltas[]=agent.message
anthropic-version: 2026-10-21
anthropic-beta: managed-agents-2026-04-01
x-api-key: <key>
```

The value `agent.message` previews the agent's messages, which is what the speech draft needs. The parameter accepts `agent.thinking` as well, for a client that wants previews of thinking events. A request without `event_deltas[]` still streams the session's events, only without `event_start` and `event_delta`.